During a Saturday migration, a language-learning app took its backend offline for half an hour. The team assumed that any notices from Anthropic would wait in a queue until the server returned. On Monday they learned that an encryption key had been refused over the weekend, and their logs showed no notice of it.

Organization webhooks (a Claude API beta that posts events about your organization to your URL) have a short retry window. When a delivery fails, Anthropic tries again a few times over the next few minutes. Once every attempt has failed, the event is dropped. A brief outage of the receiving endpoint is therefore enough to lose events.

After any downtime, the team should catch up directly: confirm that the endpoint's `state` is `enabled`, then check the underlying resources. For encryption keys, that means listing the keys and validating each one.